**The Claude Enterprise end-user rollout kit: purpose and contents**

Unified Claude is the Claude Enterprise experience in which chat and Cowork, previously two things a user picked between before starting, become one. An employee asks in a single place. Claude judges whether the request calls for a quick answer or a bigger task, and it moves into a bigger task only when the work needs it.

Because this changes a daily habit, Claude Academy publishes an end-user rollout kit for Claude Enterprise admins. It supplies what an admin needs to explain the change to employees and to introduce it in stages. Each piece is a template: the admin copies it, fills in bracketed blanks such as [date] and [Your name], and sends it under their own name.

Four of the six pieces address all employees:

- The **announcement template** goes out a few days before each group gets access.
- **What's changing for you** is linked from the announcement.
- The **quick-start** serves the first week that each group has access.
- The **end-user FAQ** is linked from the announcement and from the company intranet.

The other two pieces are for the people running the rollout. Admins and IT use the **rollout plan template** when they plan the pilot and the org-wide rollout. The internal support team gets the **IT helpdesk cheat sheet** before the pilot starts.

Some organizations cannot use the kit. Unified Claude isn't yet available to organizations that use zero data retention for Claude Code, the HIPAA-ready configuration, or customer-managed encryption keys, so the kit does not apply to them.